Levels 0 through 3 divide the object hierarchy of the Zoom Video SDK for Web, as laid out in the Zoom plugin's singleton hierarchy guide. Level 0 is used before SDK init to check compatibility, for example `ZoomVideo.checkSystemRequirements()`. Level 1 covers session lifecycle and getting clients, as in `client.join(...)` and `client.getChatClient()`. Level 2 has two parts: media operations on the Stream (`stream.startVideo()`, `stream.attachVideo()`) and feature-specific operations on clients (`chatClient.send(...)`). Level 3 supplies participant info such as `user.bVideoOn` and `user.displayName`.